A university careers adviser keeps meeting students who fear that automation will make legal work a poor choice, and he wants a view from someone who builds the tools. Scott Stevenson offers one. He is CEO and co-founder of Spellbook, which makes Claude-powered agents that draft and review contracts. In Anthropic's case study of Spellbook, Stevenson said, "I think it's the best time ever to be a lawyer."

His reasoning rests on lawyers he knows personally. "A lot of my lawyer friends were really not that happy with their jobs before AI," he said. "They would spend 10 hours a day copying and pasting documents. Now they're like, 'I actually love my job.'" The adviser can pass this on as Stevenson's opinion, based on his friends' experience. The case study pairs it with a figure: an agreement that took 10 hours of work now takes about one with Spellbook.